**Two failed calls, only one left a trace. Why the difference?**

*Debugging a Claude Managed Agents session with async tools. A call to a misnamed tool shows nothing in my events, but a call to a tool on a broken MCP server does.*

These are separate failure cases in the beta (header `managed-agents-2026-04-01`).

A tool that the session doesn't have, whether it never existed or you removed it, can't be called by the agent or by a script. The call doesn't run, it has no event, and the error goes to the agent.

A tool belonging to an MCP server that the API couldn't use also fails when called, but that call can have events. Events are possible there, though not guaranteed.